`session_held_by_background` and `resume_target_not_found` are values of the `startup_failure_reason` field (v0.3.274 or later) in the TypeScript Agent SDK, which names why Claude Code refused to start. `session_held_by_background` means the conversation to resume or continue is running as a background session. `resume_target_not_found` means Claude Code found no conversation to load for the session ID it was asked to resume, and this value requires Agent SDK v0.3.334 or later.